# Pull Request: Bound the Nightly Event Watcher (Claude Managed Agents, Python)

**Summary.** The nightly job that watches a Claude Managed Agents session now uses the Anthropic Python SDK and gives up after five minutes.

**Why.** The watcher called the API through raw `requests` with `timeout=(5, 60)`, and the team had read 60 as a cap on the call. It is a per-chunk read timeout. Each byte that arrives resets it, so a response that trickles in can block the call forever. Switching to `httpx.Timeout(120)` was suggested and rejected, because that setting is also per chunk.

**Changes.**

1. Events are read with `client.beta.sessions.events.list(session_id=session.id)`. The SDK is the preferred route over hand-written `requests` or `httpx` calls. The events are in `.data`, each with a `type` and an `id`.
2. The loop compares `time.monotonic()` with a deadline and exits explicitly.
3. Replies go through `client.beta.sessions.events.send`. That one method posts both tool results and tool confirmations. It takes the session ID, either positionally as `session.id` or as `session_id=session.id`, and an `events` list of dictionaries.

```python
import time

deadline = time.monotonic() + 300
while True:
    if time.monotonic() > deadline:
        raise TimeoutError("watcher exceeded five minutes")
    events = client.beta.sessions.events.list(session_id=session.id)
    for event in events.data:
        print(f"{event.type}: {event.id}")
    if watcher_done(events.data):  # our own helper
        break
    time.sleep(2)
```

**Alternative considered.** Wrapping the work in `asyncio.wait_for()` is the other way to get a hard wall-clock deadline. This job is synchronous, so the loop-level clock check was the smaller change.

**Review request.** Please confirm that no raw HTTP call remains in the watcher with a read timeout as its only limit.